**Where the text `{minimum: 100}` in a description comes from**

Finding `{minimum: 100}` in a field's description, on a field typed as a plain integer, is a sign that a Claude SDK helper rewrote the schema. The original field carried the constraint `minimum: 100`, which structured outputs don't support. The helper took the keyword out and recorded it as description text, so Claude receives the simpler schema. This behavior is the SDK's schema transformation, found in most helpers though not in the Java SDK.